**The Claude Cookbooks sub-agents example has Opus acting as the sub-agent under Haiku, correct?**

You have the roles reversed. The Sub-agents recipe in the Claude Cookbooks (anthropics/claude-cookbooks on GitHub) teaches how to use Haiku as the sub-agent, in combination with Opus. In the README's table of recipes it is listed under the Advanced Techniques category, but the notebook file itself is stored in the `multimodal` folder, at `multimodal/using_sub_agents.ipynb`. That path is where to look if you are browsing the repository's folders for it.